A developer building a custom Zoom meeting interface on Windows has to decide who renders the video: the SDK, the app, or both. Letting the SDK render means the SDK-Rendered approach (`ICustomizedVideoContainer`). Rendering in the app means the Self-Rendered approach (`IZoomSDKRenderer` plus raw data), and combining the two is called Hybrid. Help with picking one of these three comes from the decision guide in the Meeting SDK (Windows) skill of the Zoom plugin, found at `partner-built/zoom-plugin` in Anthropic's knowledge-work-plugins repository.